**`guest_policy` in `ccr_agent_updated`**

`guest_policy` is an optional field on the Compliance API activity `ccr_agent_updated`, present only when the update changed it. It states a Claude Code agent's response policy for Slack channels that include guest users and for Slack Connect channels shared with other organizations. The value is "allow", "restrict", "channel" or "default". With "channel", the agent responds using only that channel's own content and configuration. "default" means the update removed the agent-specific policy, so the agent inherits the surrounding default. In Slack Connect channels, "allow" gives at most "channel" access.